Omar, a graduate student who uses only a keyboard, asked Claude for a reading summary built as a web page. It opened in the artifact panel beside his conversation, but Tab jumps right past the content and the Down arrow doesn't move the page. He suspects his browser settings.

The cause is a known limitation of Claude artifacts. When an artifact that Claude wrote as a web page contains no links or buttons, Tab skips it and the arrow keys don't scroll it. Omar's summary is plain text and headings with neither links nor buttons, so it fits that case exactly. Anthropic asks to hear about anything that doesn't work with a keyboard or screen reader, and the Claude Help Center article on how to get support explains how to reach the team.